**Q: I've used the `ai-governance-legal` plugin for a while. Am I right that policy-monitor can answer a one-off question too, not only do the weekly run?**

Yes. In the AI Governance Plugin from Anthropic's claude-for-legal repository, this command works in two modes:

```
/ai-governance-legal:policy-monitor
```

One mode is a weekly sweep for AI policy drift, meaning divergence between your AI governance policy and your actual practice. The other is a direct query about a proposed new practice. The skill crawls outputs for practice drift and drafts AI policy language updates.

The sweep requires an outputs folder to be configured, which is set during setup. Direct-query mode works without that folder. The drafted language is for attorney review.